Sofia, a freelance web developer, was tidying her permission rules in Claude Code and opened the confirmation for deleting one. She changed her mind and pressed Ctrl+C twice. In an earlier version that quit the program, so she braced for it, but this time she stayed in her session.

Claude Code 2.1.318 explains the difference. Three views under this command now use the standard dialog:

```
/permissions
```

The views are rule details, built-in rules and delete confirmation. In them, pressing Ctrl+C twice now goes back or cancels instead of quitting. Sofia can use that key press to back out of a rule's details or to abandon a deletion while Claude Code keeps running.